**Working backward from a processed request with no thinking blocks**

Here is a tool-use conversation in the form that the Claude API processed it.

```text
User:      What's the weather in Paris?
Assistant: [tool_use]
User:      [tool_result, cache breakpoint]
Assistant: [text]
User:      [text, cache breakpoint]
```

The developer's version had a block of Claude's reasoning at the start of each assistant message.

```text
User:      What's the weather in Paris?
Assistant: [thinking 1] [tool_use]
User:      [tool_result, cache breakpoint]
Assistant: [thinking 2] [text]
User:      [text, cache breakpoint]
```

The difference comes from thinking stripping, set off by the final user text message. It is the default on a model that retains only the current turn's thinking, such as Claude Haiku 4.5.